Missed callbacks in a Zoom Video SDK application on Windows can come from the order of two calls. When the program joins the session first and registers its delegate (the callback handler, here the class `MyDelegate`) afterward, the registration is too late:

```cpp
// WRONG - callbacks will be missed
g_sdk->joinSession(context);
g_sdk->addListener(new MyDelegate());  // Too late!
```

The fix is to call `g_sdk->addListener(new MyDelegate());` first and `g_sdk->joinSession(context);` second, where `g_sdk` points to the SDK object. The Zoom plugin's Session Join Pattern example states this rule as "Register Delegate BEFORE Joining".